**Isn't content moderation with an LLM always a true/false call? I can't see how I'd make Claude stricter or looser without rewriting everything.**

It doesn't have to be true/false. You can define several categories that stand for different levels of risk and ask Claude to place each message in one of them. Anthropic's content moderation guide, for instance, uses no, low, medium and high risk.

Those levels give you a way to adjust how aggressive your moderation is, because your application decides what action each level triggers. One example policy treats the top two levels differently: a user query rated high risk is blocked automatically, and a user who piles up many medium-risk queries is flagged for a human reviewer. To tighten or relax enforcement, you change which levels lead to which actions.